**Code review: Claude Code settings for an Amazon Bedrock deployment**

The team uses the Bedrock Invoke API directly, without a Claude apps gateway. The proposed change had two parts. The first was a line for each developer's shell:

```bash
export ANTHROPIC_BEDROCK_SERVICE_TIER=flex
```

The second was a settings file:

```json
{
  "env": {
    "ANTHROPIC_CUSTOM_HEADERS": "X-Amzn-Bedrock-GuardrailIdentifier: your-guardrail-id"
  }
}
```

**Comment 1: move the service tier into settings.** The description says background sessions started from a terminal should use the `flex` service tier, one of Bedrock's cost and latency options. Those sessions see an exported value only if the shell that started the supervisor exported it. The `env` block of settings is the place that covers them.

**Comment 2: add the version header.** Applying an Amazon Bedrock Guardrail for content filtering without a gateway uses two headers in `ANTHROPIC_CUSTOM_HEADERS`: `X-Amzn-Bedrock-GuardrailIdentifier` and `X-Amzn-Bedrock-GuardrailVersion`, joined by `\n`. If the team adopts a Claude apps gateway later, the gateway has a separate procedure for applying a Guardrail.

**Comment 3: the 200K window isn't configured.** The description also asks for a 200K context window on Sonnet 5, which runs with the 1M token window by default on Bedrock. Setting `CLAUDE_CODE_DISABLE_1M_CONTEXT=1` keeps 200K.

Revised settings:

```json
{
  "env": {
    "ANTHROPIC_BEDROCK_SERVICE_TIER": "flex",
    "CLAUDE_CODE_DISABLE_1M_CONTEXT": "1",
    "ANTHROPIC_CUSTOM_HEADERS": "X-Amzn-Bedrock-GuardrailIdentifier: your-guardrail-id\nX-Amzn-Bedrock-GuardrailVersion: 1"
  }
}
```